Priya runs IT for a logistics firm, and her team has built three internal Claude plugins. So far she has been telling colleagues one by one where to find them, and she wants a single place to publish them for everyone on Claude Desktop on 3P.

The recommended way is a plugin marketplace, a catalog file named `marketplace.json` that lists plugins and is hosted in a git repository or over HTTPS. Priya adds the marketplace wherever she already manages her Claude Desktop configuration, and there are three such places:

- **MDM or a bootstrap server**: she adds an entry to `allowedPluginMarketplaces`.
- **Enterprise Admin Console**: she adds it on the **Plugins** page under **Desktop 3P**.
- **In-app configuration window**: she uses **Add marketplace** under **Plugins**.

After that, Claude Desktop keeps each device in sync with the marketplace, in both the Claude and Code tabs.